**Does Claude Sonnet 4.6 reason between tool calls on bedrock-runtime, or must we upgrade first?**

No upgrade is needed. Claude Sonnet 4.6 has interleaved thinking, the name for reasoning between tool calls, on Amazon Bedrock (bedrock-runtime) through the Messages API. The full list of models where it is available there:

- Claude Sonnet 5.6, 5.5, 5 and 4.6
- Claude Opus 5.6, 5.5, 5, 4.8, 4.7 and 4.6
- Claude Fable 5.2, 5.1 and 5
- Claude Mythos 5.2 and 5.1
- Claude Haiku 5.5

Claude Opus 4.5 and Claude Haiku 4.5 are in beta on bedrock-runtime, and they interleave only with the deprecated extended thinking.